**I had assumed Message Batches and message threads only lose ZDR eligibility once resumption is switched on. If I leave it off, are they eligible?**

No, leaving it off changes nothing. Message threads and Message Batches on Claude Platform aren't eligible for zero data retention (ZDR) in either case, with Resumable Messages or without them.

Resumable Messages are the beta feature that pauses a long response and continues it in a later request with a resumption token. That feature is itself eligible for ZDR, subject to each model's own data retention requirements. Its eligibility doesn't extend to a message thread or a batch, and it isn't the reason those two are ineligible.